`Anthropic::Client.new(timeout: 20)` builds an Anthropic Ruby SDK client whose requests to the Claude API default to a 20-second timeout. The value replaces the 10 minutes that non-streaming requests get when nothing is configured. It reaches streams as well: any stream from this client that runs past 20 seconds is ended.

```ruby
anthropic = Anthropic::Client.new(
  timeout: 20 # 20 seconds (default is 10 minutes)
)
```